**`prewarm_cache()`: a startup helper with the Anthropic Python SDK**

`prewarm_cache()` below loads a system prompt into the Claude prompt cache by calling `claude-opus-5-6` with `max_tokens=0` and the placeholder message `"warmup"`, which is read but never answered. The `SYSTEM_PROMPT` list carries the `cache_control` breakpoint and is defined once, so real requests can pass the identical value with the same model, a normal `max_tokens` such as 1024, and the user's text.

```python
client = anthropic.Anthropic()

SYSTEM_PROMPT = [
    {
        "type": "text",
        "text": "You are an expert software engineer...",
        "cache_control": {"type": "ephemeral"},
    }
]

def prewarm_cache() -> None:
    client.messages.create(
        model="claude-opus-5-6",
        max_tokens=0,
        system=SYSTEM_PROMPT,
        messages=[{"role": "user", "content": "warmup"}],
    )

prewarm_cache()
```